**Q: Design review tomorrow. We rely on prompt caching and want to vary effort per turn. Top-level `output_config.effort` or a system message, and why?**

Choose the system message. Per-message effort, a Claude API beta, is preferred over changing the top-level value between requests, and the reason is the cache. A per-message change adds a `role: "system"` message with empty `content` and a new `output_config.effort`. Everything before that message is unchanged, so the cached prefix still matches. Changing the top-level value can invalidate all or part of the prompt cache.

Note two requirements for your review. The request must carry the `mid-conversation-output-config-2026-07-01` beta header, and the model must support the feature, which Claude Fable 5, for example, does not.